**Q: I've got a paragraph of notes describing a Spotify campaign I want to run. Can Claude's Spotify plugin turn that into the whole thing, or do I have to build each piece separately?**

The Spotify Ads API plugin in the Claude plugin marketplace has a component for this, called `build-campaign`. It creates a full campaign from a plain-text description, and "full" here means the campaign, its ad sets and its ads. To do so, it parses your natural language into structured API calls. For safer creation, `build-campaign` prefers the draft workflow, in which items are staged as drafts, with batch validation.